Veeva AI is, in Veeva's description, industry-specific agentic AI for life sciences. It draws on Veeva's applications, data and domain expertise together with Anthropic's Claude. In a testimonial on Anthropic's Claude for Life Science Teams page, Veeva called this a unique combination and said it allows the company to bring the promise of AI to life sciences at scale.